`environment.*` is a family of four webhook event types covering the lifecycle of environments in Claude Managed Agents. It arrived on July 22, 2026, together with `memory_store.*`, a family of three event types covering the lifecycle of memory stores. With these seven types, an application can respond to lifecycle changes in either resource through webhooks and has no need to poll for them.